**Q: The Slack × Claude Managed Agents quickstart lists "outcomes" and "custom tools" as extensions. What's the difference, and which events does each use?**

Outcomes give you a rubric-graded iterate loop. To use one, the bridge sends a `user.define_outcome` event instead of a `user.message` event.

Custom tools are about where execution happens: they provide host-side execution. That extension works through a pair of events, `agent.custom_tool_use` and `user.custom_tool_result`.

Both appear among the optional extensions that the quickstart's CLAUDE.md has Claude offer after the base bridge works, with exact event shapes taken from the `/claude-api` skill's `shared/managed-agents-*.md` docs.